Beatriz is both the operations director and the Primary Owner of her nonprofit's Claude Enterprise organization. She pencils in a relaxed six-month schedule for switching to a cloud provider, assuming old chats can be recovered at the end. She also can't find the export button her staff describe.

Two cautions apply when moving to Claude Desktop on 3P (Claude Desktop on a third-party provider). First, content that a user has deleted, or that retention settings have removed, isn't included in any export. Beatriz should check the organization's retention period before she sets the timeline.

Second, Primary Owners don't see the personal "Export data" button, which explains why her screen differs from her staff's. She should join the pilot and use it to test how her own history, as Primary Owner, will move.